Testing the prefix check on Claude Sonnet 5.6 should happen outside a batch. The prefix check is the Messages API's verification that nothing before a returned thinking block has changed. A batch item that fails it returns no error by default, and the API can drop the item's failing thinking blocks. A batch run can therefore hide the edits to earlier turns that the test is meant to reveal.